**Saving a Claude Cowork task as a custom skill**

A custom skill such as `/competitor-comparison` captures a finished Claude Cowork task so it runs with your standards from then on. First tell Claude your own rules for the task, such as your deck template and your matrix columns. Then send this prompt:

```
Make what we've done in this task so far into a skill called /competitor-comparison.
```

Review the skill that Claude produces, and save it if Claude hasn't already done so.